**Where do I look up how long tunnel credentials last? And is that the same place as the Helm chart options? Just inherited a Claude Enterprise MCP tunnel.**

Those are two separate references for MCP tunnels in Claude Enterprise. **Limits and credentials** covers credential lifetimes and maximums, so it answers how long a credential lasts and how many of something a tunnel allows. **Configuration** covers the proxy settings and the chart values.

Sort your question by whether it concerns a setting or a ceiling. A chart value such as `gateway.replicaCount`, which is 2 by default, is a configuration matter. Caps such as three tunnel clients across all installs of the tunnel stack, or two certificate authorities per tunnel, are limits. Adding a cluster involves both, because the replica counts must total three tunnel clients or fewer.